Daniel maintains the HTTP wrapper that his company's internal tools share. He is adding a call that fetches something a teammate built with Claude, and the wrapper needs a list of which request headers to allow.

For the Compliance API's Download Code Artifact Content endpoint, `GET /v1/compliance/apps/code/artifacts/{artifact_id}/content`, two header parameters are defined. One is `anthropic-version`, a string. The other is `x-api-key`, also a string, and it is optional. A request can send the version header and pass the Compliance API key as a Bearer token, with no `x-api-key` at all:

```bash
curl https://api.anthropic.com/v1/compliance/apps/code/artifacts/$ARTIFACT_ID/content \
    -H 'anthropic-version: 2026-10-21' \
    -H "Authorization: Bearer $ANTHROPIC_COMPLIANCE_API_KEY"
```

So Daniel's wrapper should set `anthropic-version` on this call and should not insist that `x-api-key` be present.